**We launch sessions on our self-hosted runners through a custom wrapper script. Could that be why the auto mode review line never shows up in the log?**

It's one of the standard things to check. When a Claude Code self-hosted runner logs no `auto mode server check` line for your test session, confirm that the wrapper script keeps file descriptor 3 attached. That log line is how you see whether auto mode's server-side classifier review reached the session, and without it the test is inconclusive.

Also search the log since the runner last started for a `[runner:warn]` line containing `Claude Code started without`, which flags a wrapper that dropped a variable or file descriptor the runner passes. The check requires Claude Code v2.1.341 or later on runner and session; self-hosted environments are in public beta on Team and Enterprise plans.